**Q: Two things about offline Claude Desktop on Linux. What keeps apt from swapping it for the normal build? And we repackage vendor `.deb` files in-house, so is there anything we must preserve?**

The offline package writes an apt pin, a rule for which versions `apt` may install, and that pin blocks standard versions of Claude Desktop. It isn't absolute: a pin that you set yourself on `claude-desktop` can override it, so review any pins your organization applies to that package name.

When you repackage the file, keep `+offline` in its version. Offline versions end in that suffix, and you can see the installed version on a device with:

```bash
dpkg-query -W claude-desktop
```